To automate work in a ClickUp workspace with AI, a user needs a way for an agent to reach the tasks, docs and Chat held there. The Claude marketplace lists a product for this purpose, the ClickUp connector. By the listing's own description, it connects AI tools directly to those parts of ClickUp "and more", and the interaction between agents like Claude and the workspace is secure and takes place in real time.